**Q: Once the metrics-review skill has produced its report, is that the end, or can it help set up ongoing monitoring?**

The report is followed by a last step called Follow Up. In the metrics-review skill of Anthropic's Product Management plugin, Claude is told, after generating the review, to ask whether any metric needs deeper investigation and to make three offers. For ongoing monitoring, it is to offer a dashboard spec. For areas of concern flagged in the review, it is to offer drafted experiment proposals. For teams that repeat the exercise, it is to offer to set up a metrics review template for recurring use. All three are presented as offers after the review is finished.